Rubric-graded work in Claude Managed Agents (beta) can finish in four ways. The artifact meets the rubric (`satisfied`), the iteration limit is hit (`max_iterations_reached`), the rubric fundamentally mismatches the task (`failed`), or a `user.interrupt` stops it (`interrupted`). A grading pass that only asks for more changes does not finish anything; its value is `needs_revision`, and the session carries on with another iteration. A client deciding whether the outcome is over reads these values from `result` on the `span.outcome_evaluation_end` event.